Three operational topics in a clinical trial protocol each get a line count when Claude drafts them: 30 lines for the future use of stored specimens and data (Section 10.4), 40 lines for key roles and study governance (Section 10.5), and 50 lines for safety oversight (Section 10.6). The resulting draft is a preliminary protocol and carries no FDA or institutional review board determination or approval. These instructions come from `04-protocol-operations.md`, the Step 4 reference file of the clinical-trial-protocol skill in the anthropics/healthcare repository on GitHub.